A job-board team drafts a plan for an agent that opens employers' career pages and collects openings. The plan says "Claude Opus 5.6 on Microsoft Foundry, with Claude Fable 5.2 as a fallback", without saying which hosting option.

That omission matters for the browser use tool (`browser_toolset_20260801`), through which Claude drives a browser that the team runs. On Microsoft Foundry (hosted on Azure), the tool's model list has no Claude Fable model and no Claude Mythos model, and Claude Opus 5.6 is absent too. The Opus versions listed there are Claude Opus 5.5, Claude Opus 5 and Claude Opus 4.8.

Microsoft Foundry (hosted on Anthropic) has a longer list, which includes Claude Opus 5.6 and Claude Fable 5.2. The team can keep its plan on that hosting option, or stay Azure-hosted and choose a model such as Claude Opus 5.5 or Claude Sonnet 5.6.